A recruiting app has a settings screen where admins pick the Claude model for an agent that posts jobs on careers websites. The developer needs to fill that dropdown with model IDs the agent can use.

The agent is built on the browser toolset in the Anthropic TypeScript SDK. Browser and computer use with the SDK toolsets (beta, Python and TypeScript) lists fourteen supported models:

- `claude-fable-5-2`, `claude-fable-5-1`, `claude-fable-5`
- `claude-mythos-5-2`, `claude-mythos-5-1`, `claude-mythos-5`
- `claude-opus-5-6`, `claude-opus-5-5`, `claude-opus-5`, `claude-opus-4-8`
- `claude-sonnet-5-6`, `claude-sonnet-5-5`, `claude-sonnet-5`
- `claude-haiku-5-5`

The dropdown should draw its choices from these IDs, and the selected value goes into the `model` field of the tool runner call. Within the list, `claude-opus-4-8` is the only version 4 model and `claude-haiku-5-5` is the only Haiku model.